By default the Claude Code self-hosted orchestrator runs at most four `spawn-runner` hooks at once and claims at most four spawn requests in a poll. Both limits come from `--hook-concurrency`. A hook still running after 60 seconds has its whole process tree terminated, a deadline set by `--hook-timeout`. When raising that deadline, add the 5-second kill grace and keep the sum under `--expected-spawn-seconds`, whose default is 120. The orchestrator checks that relationship when it starts. It spawns runners for self-hosted environments, which are in public beta for Team and Enterprise plans.

```bash
claude self-hosted-runner orchestrator --hooks-dir ./hooks \
  --hook-timeout 180 --expected-spawn-seconds 300
```